**Declaring `wait_20261101` in `tools`**

`wait_20261101` is the type of the wait tool, which gives Claude a way to wait for the result of an async tool call on the Claude API (on models that support async tools). The entry in `tools` looks like this:

```json
{ "type": "wait_20261101", "name": "wait", "max_wait_seconds": 600 }
```

Claude is told the value of `max_wait_seconds`, but the API doesn't enforce it, which leaves your application to apply the limit. Without this tool, Claude's only choices would be checking on the work again and again or ending its turn with nothing to say.